Sandbox shutdown belongs to the opening stage of the maintenance window when you upgrade self-hosted Claude Managed Agents to 0.20.0. It has to happen while the old release's server is still running. A sandbox that stops after the server is gone loses any memory store files that it hasn't saved yet. The rule holds on both platforms. On Kubernetes, you delete the sandbox pods before you scale the server Deployment down. On Docker Compose, you stop the `sandbox` service and leave the rest of the stack up.